The owner of a small travel site wants a faster homepage and worries that a coding agent will make a few improvements, consider them sufficient, and quit early.

Claude Code's `/goal` command lets him define the success criteria himself, so Claude doesn't have to decide what is "good enough" and end the loop early. Each time Claude tries to stop, an evaluator model checks his condition and sends Claude back to work until the goal is met or the number of turns he defined is reached. He can write:

```
/goal get the homepage Lighthouse score to 90 or above, stop after 5 tries.
```

The Claude Code team says this evaluator check is why deterministic criteria, such as the number of tests passed or clearing a certain score threshold, are so effective. A score of 90 is such a threshold.